Replacing a Claude Console organization's IP allowlist with the Admin API (beta) takes an access token, yet a script can end up sending a key without intending to. The SDK and the `ant` CLI prefer the key when the environment offers both credentials. To make a client such as Python's `anthropic.Anthropic()` authenticate with the token, put it in `ANTHROPIC_AUTH_TOKEN` and leave `ANTHROPIC_API_KEY` unset.